**Q: Using an OAuth token, got `cannot_sign_out_privileged_member`. Who counts as privileged?**

For this error in the Claude platform's beta organization Users API, the protected members are membership admins and any member whose roles grant owner, user management, or identity and access management. The code `cannot_sign_out_privileged_member` arrives with HTTP status 403 and means that this OAuth token cannot sign out such a member through Sign Out User:

```
POST /v1/organizations/users/{user_id}/sign_out
```

The error is described in terms of an OAuth token specifically, whereas several other sign-out errors refer to an API key or token. Its `details` object is a `BetaCannotSignOutPrivilegedMemberErrorDetails` containing `error_code: "cannot_sign_out_privileged_member"`.